While drafting scoring criteria for a board-game rules explainer that runs on Claude, a developer weighed "gives an example turn" and "matches the publisher's playful tone", then cut both without telling anyone. The publisher will see only the three criteria that survived.

A rubric proposal in the `/claude-api build-eval` workflow shows its work. The rubric is the set of criteria that each output is graded against, and the proposal lists the included criteria and also those considered and left out, with a line on why. One entry could read: "Left out: playful tone, since players mainly want a ruling mid-game." The publisher, who owns the app, can then pull a dropped criterion back in, and doesn't have to wonder whether tone or examples were ever considered.